Archive-then-delete is the safe order for removing a self-hosted Claude Managed Agents session that uses a memory store. Changes that the sandbox hadn't saved can't be recovered, and this sequence gives it time to save them:

1. Point your client at your server.
2. Wait until the session isn't `running`, or the server can refuse to archive it.
3. Copy any `/workspace` files that you need, because archiving removes the volume.
4. Archive the session.
5. Wait 2 minutes.
6. Delete the session.